# Welcome letter to a new reviewer of Safety Cases

Hello, and welcome to the team.

One of your duties will be reviewing Safety Cases for our workspace, which uses Anthropic's Enterprise Frontier Safeguards (EFS). EFS is still in beta, and we use it under our agreement with Anthropic. Such an agreement includes documents like the Internal use only terms, the Commercial Terms of Service, and the Service Specific Terms.

EFS works with customer-owned storage, meaning a bucket in our own cloud account. Three kinds of data can land there, and it helps to know early which ones you will open.

Your main material is Safety Correspondence. The name covers Safety Cases, Safety Notices, and the Safety Case Responses that we write. Reviewing the Safety Cases falls to us as the customer. Don't search this category for what a user typed or what Claude answered, because it never contains prompts and responses.

When you need the text of an exchange, look for its Transcript. Each Transcript is a readable copy of a prompt and its response, made for a team like ours to read.

The third kind is Sealed Safety Data, which bundles prompts, responses, and model reasoning and is encrypted in Anthropic's format. You won't be able to read it, even though it sits in storage we own, since it exists for automated safety monitoring. It is also the category that has no alternative home: EFS requires our own bucket for it, so leaving it in Anthropic-managed storage was never an option.

See you at the first review.